**Aggregating user activity over a range of days**

One aggregated row per entity for a whole period is what rollup mode gives Claude Enterprise organizations in the Claude API. Counters that can be added are totaled over the days. Distinct counts avoid double-counting: depending on the field, the range value is an exact recomputation, an approximation (typical error under 2%), null, or a per-day sum that is exact for creation-event counts, whose daily values cannot overlap. List User Activity switches to this mode when it receives `starting_date`, an inclusive UTC YYYY-MM-DD date from 2026-01-01 onward, used instead of `date`.

```http
GET /v1/organizations/analytics/users?starting_date=2026-03-01&ending_date=2026-04-01
```